The client letters that Farah's immigration clinic students write read like law review notes, and clients keep calling to ask what they mean. As supervising attorney she wants a concrete standard to set. The build-guide skill in the legal-clinic plugin, from Anthropic's claude-for-legal repository, includes this item in its checklist for a practice-area guide: "What's the reading level for client communications? (6th grade is the usual target for legal aid)".

According to the skill, then, a 6th-grade reading level is the usual target in legal aid, and the question is still put to the supervisor to answer. Farah runs `/legal-clinic:build-guide` and gives her reading level when the checklist item comes up. The resulting guide is the file that, according to the skill, every student-facing skill reads before producing output.